Two agents in anthropics/financial-services, Anthropic's GitHub repository, are named as callers that can pass work to the Model Builder managed agent: `earnings-reviewer` and `pitch-agent`. In either case the handoff travels as a `handoff_request` from the calling agent, and the component that routes that request to Model Builder is `scripts/orchestrate.py`.